**One parser, two model generations: what differs in the responses?**

*Our code handles structured outputs from a newer Claude model, and now some traffic goes to Claude Opus 4.8 too.*

Responses from Claude 5.5 and earlier models, Opus 4.8 included, differ from later models in four ways:

1. **Stop reason.** They never return `schema_enforcement_failed`.
2. **Enums.** A value's capitalization can differ from your schema, so compare case-insensitively.
3. **Optional properties.** Claude can skip one that the schema lists before a required property, even when the input supplies a value.
4. **Streaming.** Output arrives in smaller pieces than on later models.

The second and third come with no error. For the third, either list optional properties after required ones, or mark everything required and allow `null`.